Comparing unattributed requests with total requests only works once every page of the usage report has been fetched. In the beta Usage and Cost Analytics API, for the Claude API and Claude Models on Google Cloud (Anthropic managed), grouping by `user_profile_id` gives each end customer's user profile with usage a row. Sum `requests` across all rows for the total. The figure to set against it comes from the extra row whose `user_profile_id` is `null`.